Late in a debugging session, Carla finds that a bundler chokes on an import she added to the Anthropic TypeScript SDK. She is tempted to disguise the import so the bundler skips it. Her shared code also reads a setting from `process.env` and encodes data with `Buffer`.

CLAUDE.md, the contributor guide in anthropic-sdk-typescript, closes off each shortcut. Imports must not be hidden from bundlers with `webpackIgnore` comments, variable specifiers, or `eval`. Code must not reference `process` at module scope unless a `typeof process` (or `globalThis.process?.`) guard covers it. The guide names replacements for the rest. Environment variables are read with `readEnv`, not `process.env`. Outside Node-only modules, code uses `src/internal/utils/base64.ts` and `uuid4()`, not `Buffer` or `require`. These rules appear under runtimes and bundling, since the SDK runs on Node, Deno, Bun, edge runtimes, and in browsers.